Clearing every panelist from a Zoom webinar is the job of the "Remove all panelists" endpoint. The Zoom plugin's granular OAuth scopes reference, kept in the anthropics/knowledge-work-plugins repository on GitHub, pairs it with a `delete` scope whose resource name is the singular `panelist`. A base form, an `:admin` form and a `:master` form are all listed:

```
webinar:delete:panelist
webinar:delete:panelist:admin
webinar:delete:panelist:master
```